**My LLM app already has some partial tracing. If I use the Langfuse plugin in Claude Code to set up instrumentation, does it look at what I have first?**

Yes. The Langfuse plugin for Claude Code includes a guided instrumentation workflow, and that workflow assesses the project's current setup. Instrumentation here means adding the tracing and observability that Langfuse, the open-source LLM engineering platform, works with. The workflow adds three things: a proper span hierarchy (how the spans of a trace nest within one another), token tracking, and PII masking, where PII stands for personally identifiable information. A request such as "Set up Langfuse tracing in my project" is the kind of prompt the plugin's listing suggests for tracing setup.